**One key, rotated weekly, until December 15, 2026**

A single API key is the most an individual grant holder may use before December 15, 2026, and it comes with conditions. It has to be swapped for a new one at least every 7 days, kept in a password manager or local secrets store, and neither given to anyone else nor written into source code. Anthropic can enforce a 7-day key lifetime and can turn API keys off starting on that date. The allowance belongs to Defense Access for Individuals in Anthropic's Cyber Verification Program.